Samir hits a circular problem while deploying the Modal demo from anthropics/claude-quickstarts: the app needs a webhook secret, but Anthropic issues that secret only after he registers a URL he does not yet have.

A placeholder breaks the circle. From the `modal` directory:

```sh
modal secret create self-hosted-sandboxes-secrets \
    ANTHROPIC_WEBHOOK_SECRET=placeholder \
    ANTHROPIC_ENVIRONMENT_ID='env_...' \
    ANTHROPIC_ENVIRONMENT_KEY='sk-ant-oat...'
modal deploy modal_sandbox_webhook.py
```

The deploy prints a `*.modal.run` URL. He registers it in the Console (Manage -> Webhooks) for the event `session.status_run_started`, in the same workspace as the environment. The Console issues a `whsec_...` secret, and he re-creates the Modal secret with it, using `--force`:

```sh
modal secret create self-hosted-sandboxes-secrets \
    ANTHROPIC_WEBHOOK_SECRET='whsec_...' \
    ANTHROPIC_ENVIRONMENT_ID='env_...' \
    ANTHROPIC_ENVIRONMENT_KEY='sk-ant-oat...' \
    --force
```